A Claude Code run that halts before the task is finished has a simple remedy when you are present: type `continue`. When the run is unattended, something else has to put Claude back on the job, and either `/goal` or a `Stop` hook can do that. Preemptive urging to persist or not be lazy is unnecessary, since current models typically carry an agreed task through unprompted. Supplying a check that Claude must pass remains worthwhile.